The **Workspace settings updated.** message appears in the Claude Console after you click **Confirm** to attach a customer-managed encryption key (CMEK) to a Claude Platform workspace, a step that can't be undone. Evidence of actual use comes from elsewhere: once the key takes effect, your cloud provider's audit log shows Anthropic's calls to it. For Google Cloud KMS, Cloud Logging records that use when the Data Access audit logs (Data Read and Data Write) are on, and they're off by default.